**Q: I assumed every item in Claude's reply has a `.text` I can print. With thinking and tools on, how do I read the different pieces in the Python SDK?**

Check `block.type` first, because each kind of block in `response.content` has its own attributes in the Anthropic Python SDK. A `thinking` block holds the reasoning in `block.thinking` and its signature in `block.signature`. A `text` block holds `block.text`. A `tool_use` block, which is a request to run a tool, has `block.name`, `block.input` and `block.id`.

```python
for block in response.content:
    if block.type == "thinking":
        print(block.thinking, block.signature)
    elif block.type == "text":
        print(block.text)
    elif block.type == "tool_use":
        print(block.name, block.input, block.id)
```

On Claude Sonnet 5.5, thinking text comes back empty unless the request sets `"display": "summarized"` in the `thinking` parameter, since the default is `"omitted"`.